Putting a Model Context Protocol (MCP) server on Streamable HTTP with Express takes three pieces in v2 of the MCP TypeScript SDK: a web-standard handler built from the server factory, an Express app, and an adapter between the two. Here the app listens on port 3000 of `127.0.0.1`. The handler comes from `createMcpHandler`, the app from `createMcpExpressApp`, and the adapter is `toNodeHandler`.

```typescript
import { createMcpExpressApp } from "@modelcontextprotocol/express";
import { toNodeHandler } from "@modelcontextprotocol/node";
import { createMcpHandler } from "@modelcontextprotocol/server";

const handler = createMcpHandler(createServer);
const app = createMcpExpressApp();
const nodeHandler = toNodeHandler(handler);
app.all("/mcp", (req, res) => void nodeHandler(req, res, req.body));
app.listen(3000, "127.0.0.1");
```